**`applies_to_all_workspaces` on a federation rule**

`applies_to_all_workspaces` is an optional boolean on a Claude API federation rule (beta). Set to true, it enables the rule for every workspace in the organization, including workspaces created after the rule. At token exchange, when an external JWT is traded for an access token, the rule's `workspace_ids` list is then ignored. The list may still contain entries.

```json
"applies_to_all_workspaces": true
```